**Choosing when to split planning from reading**

If nobody is allowed to answer from memory, the reading happens regardless, and the open matters are the rate at which it bills and whether it runs in parallel. That condition favors a Claude Managed Agents (beta) team with a frontier orchestrator and cheaper workers (by default `claude-fable-5-1` and `claude-sonnet-5-5` in the Claude Cookbook orchestrator-pattern notebook). Hunting for a single answer buried in a large search space, as BrowseComp-style benchmarks do, rewards the frontier model's search intuition more, so the team's edge shrinks. The first type of task is called a coverage question and the second a discovery question.